A library's interlibrary-loan agent uses half a dozen tools, and its developer has begun wrapping each one in a stopwatch and an error counter to learn which is misbehaving. Claude Managed Agents (beta) already reports this in the Claude Console. Inside the session viewer, which Developers and Admins can open from `platform.claude.com/sessions`, the Inspector side panel has a Tools tab.

The tab lists the tools that the session's agents are configured with and gives call counts, failures and median duration. A high failure count points to a broken tool, and a long median duration points to a slow one. Selecting a tool brings up its individual calls, and from any of them the developer can jump to the transcript, where the call appears with its inputs and result.